The Example Remote Server is a remote MCP (Model Context Protocol) server that people can use to try adding a Custom Connector in Claude. A Custom Connector links Claude to an MCP server hosted on the internet. In Claude's Connectors settings, click "Add", select "Add custom connector", and paste the example server's URL into the dialog:

```text
https://example-server.modelcontextprotocol.io/mcp
```